**Verbose responses in a first eval run**

Longer responses than necessary are a likely result when an evaluation prompt gives Claude no formatting instructions. The Claude Academy course "Building with the Claude API" shows this in its example results, without naming the model version, and treats it as an issue to fix by refining the prompt over later iterations. The cause is the deliberately minimal Python template, which contains only the line "Please solve the following task:" and the text of the task.

```python
prompt = f"""
Please solve the following task:

{test_case["task"]}
"""
```